**Full JSON body for a thinking request to Claude Haiku 5.5, please**

*No theory needed. I want something to paste into my test harness.*

This Messages API body uses adaptive thinking on Claude Haiku 5.5:

```json
{
  "model": "claude-haiku-5-5",
  "max_tokens": 16000,
  "thinking": { "type": "adaptive" },
  "output_config": { "effort": "medium" },
  "messages": [{ "role": "user", "content": "..." }]
}
```

It stands in for a Claude Haiku 4.5 request that carried `"thinking": {"type": "enabled", "budget_tokens": 8000}` with the same `max_tokens` and `messages`. Besides the model ID, two parts differ. The `thinking` value becomes `adaptive` and has no token budget, and the new `output_config.effort` field sets how much the model thinks. Don't carry the old `enabled` value over, because Claude Haiku 5.5 answers it with a 400 error.